**Blank lifecycle stage on a contact: lead-triage drops it from the list, correct?**

Not correct. The lead-triage skill in Anthropic's Small Business plugin tells Claude to include a contact whose lifecycle stage is blank, but with a warning flag attached:

```
"⚠ Lifecycle stage not set — confirm this is a lead before calling."
```

For contacts that do have a stage, the filter is strict: `lifecyclestage` must be Lead or MQL only. The skill's stated reason is that calling a `Customer` or `Evangelist` as a lead prospect is embarrassing. Its bad example shows what happens when the lifecycle filter is not applied, with an existing customer appearing as #2 on the list.